Two partners at a small fund disagree about a drug's odds of success, and each time one changes a number, their analyst rebuilds half a spreadsheet by hand.

Asking Claude for a downloadable model removes that rework. In a biotech due-diligence example with Claude Opus 5.5, Claude built `meridian-therapeutics-pipeline-model.xlsx`, with adjustable inputs for all key variables. Changing any assumption automatically recalculates pipeline NPV (net present value) and the dilution scenarios. The accompanying interactive dashboard lets the user toggle between scenarios and adjust probability of success, peak sales, discount rate and timeline delay while the valuation recalculates in real time.

The partners still own the inputs. Per-share estimates depend on the user's discount rate, probability weights and dilution assumptions, so each partner can enter their own. The projections reflect those inputs and may not match actual outcomes.